An email with an attachment can't be sent, forwarded, or drafted through Claude's Microsoft 365 connector, because attachments are unsupported in every write tool and such messages are rejected. For attachment-free mail on a work or school account, in an organization that has enabled write tools, the permission that lets mail leave the mailbox is `Mail.Send`. It backs three tools: `outlook_send_draft` for a draft that already exists, `outlook_forward_mail` for passing along an existing message, and `outlook_send_mail` for sending an email as the user.